An agent whose context fills up mostly with tool output faces two risks: being cut off at the hard token limit, and recalling less accurately as the window grows, an effect called context rot. The Claude API can cap that growth without spending any inference, through the tool-result clearing edit `clear_tool_uses_20250919` (beta `context-management-2025-06-27`). If the bloat comes from user messages or the agent's reasoning, this edit won't reduce it, and nothing it does carries over to a new session.